A document-conversion service written in Python crashes on an exception now and then. Afterward, some conversion workers keep running, a finished conversion never appears in the chat history, and resumed chats still show jobs as in progress.

The conversions are async tool calls on the Claude Messages API, each answered with a `running` result before its real outcome. Anthropic's example Python loop puts its cleanup in a `finally` block, which runs when the loop stops, even after a failed request or an error during a wait. The block does three things. It adds to `messages` the final results that the loop didn't send. It stops the work of each running call. It ends each of those calls with a `failed` result in `messages`. Stopping the work and writing the result are separate steps, because a `failed` result only tells Claude that the call has ended.